# Thresholds in payroll-prep: Hours Checks and Cross-Checks Compared

The payroll-prep skill, part of Anthropic's Small Business plugin, flags unusual payroll data for the owner to review. Its `anomaly_rules.md` file gives these triggers for a person's hours.

| Check | Trigger | Note in the rules |
|---|---|---|
| Overtime pattern | Above 125% of the person's trailing 4-period average overtime, or any overtime for someone who normally has none | Measured against the person's own pattern |
| Schedule | Total hours more than 10% above schedule | Only when a schedule exists |
| Zero hours | No hours for someone who normally works | Often a missing timesheet, sometimes a quiet termination |
| Long day | Over 16 hours in a day | Almost always a punch error, occasionally real |
| Long shift | Any single shift over 12 hours | Fires on the first run, with nothing on file |
| Streak | Seven consecutive days worked | Matters for fatigue and, in some states, premium pay |

The 12-hour check differs from the rest. The rules state that every other hours check needs a baseline, schedule or stated policy for comparison, which leaves them silent the first time payroll is run. The 12-hour rule needs none of these, so it catches a missed clock-out, a 19-hour shift for instance, that the others cannot see yet.

A separate group, the cross-checks, looks beyond one person's timesheet. The first fires when gross pay for the whole run moves more than 10% from the prior period, and the flag must name what drove the change. The second applies when the business tracks labor to jobs, and it fires if labor hours fail to reconcile to job hours. The third catches a job that has labor charged to it without an active work order.